When an agent in a Claude Managed Agents session calls a custom tool, the session needs that call's result from the client, and it can be idle with `stop_reason: requires_action` while it waits. The client hands the result over in an event of type `user.custom_tool_result`. As with other client events, the destination is `/v1/sessions/{id}/events`, reached in the Python SDK through the beta method `client.beta.sessions.events.send`.